# The two Claude buttons in Claude Platform OAuth

An application that uses Claude Platform OAuth can show two buttons that carry the Claude name and logo. The first is the sign-in button, which a person clicks to sign in with Claude. The second is the Linked billing button, which starts the approval step of the Linked billing feature. The two share one design, so they look like members of the same family on a page.

The rules for the words differ. For sign-in, a developer chooses among six labels:

- Sign in with Claude
- Sign up with Claude
- Continue with Claude
- Log in with Claude
- Link your Claude account
- Link your Claude identity

Linked billing offers no such choice. Its button reads **Link your Claude organization**. The three labels that begin with "Link your Claude" are easy to confuse, and the last word separates them: "account" and "identity" belong to sign-in, while "organization" belongs to Linked billing.

Both buttons are part of a product that is still in beta. Claude Platform OAuth is a Beta Service, which means prerelease software. Anthropic provides it under two things together: the developer's agreement with Anthropic, of which the Commercial Terms of Service are one example, and the Service Specific Terms. A team that adds either button is therefore building on a prerelease service.